**Can we get Claude security posture changes into our SIEM, and what kind of key do I ask the admin for?**

Yes. Security posture activities can reach your security information and event management (SIEM) system as events if your integration reads them on a schedule from the Activity Feed of the Compliance API. You run the reader, it requests the activities, and it stores them in the SIEM.

Ask for a Compliance Access Key that covers the organization whose activities you want. That key needs one of two scopes: `read:compliance_activities` or `read:org_audit`. Either one is enough, so you don't have to request both. The Compliance API also has to be enabled, and you should confirm that your organization has Security posture activities before you build the integration.